For a kitchen-renovation planner, a developer wrote a keyword router that decides whether the plumbing helper or the cabinetry helper should answer, and assumed every helper had to be named at startup.

Claude Managed Agents (beta) makes that router unnecessary. A multiagent session references the delegating agent and an environment, as in this Python call:

```python
session = client.beta.sessions.create(
    agent=lead_agent.id,
    environment_id=environment.id,
)
```

The helpers are already recorded in the lead's definition, in the `subagents.predefined_agents` list of its `multiagent` block, and the lead delegates to them as needed. It can also delegate to inline agents, which are unsaved agents it defines while handing out work. They are on by default; setting `subagents.inline_agents` to `{"type": "disabled"}` turns them off for delegation, provided the list holds at least one agent. This applies to the `multiagent_20261001` type, which Amazon Bedrock doesn't offer.